Shoppers using a used-car advisor built on the Claude API watch a spinner while its tools run. A model-specification lookup repeats for the same cars, a dealer feed sometimes hangs, and a custom history-report tool is always slow.

Each delay has a remedy in the application. Results of repeated lookups can be cached, which covers the specifications. A timeout stops the dealer feed from holding up the task indefinitely. Where the task allows it, a slow tool can also be moved off the critical path, the chain of steps that the answer has to wait for.

For the history report, Claude Platform offers async tools. With them, the application answers a slow custom tool's call right away, and Claude keeps working while the tool runs. The advisor can go on comparing specifications while the report is still being produced.